**Asking for refresh tokens as an MCP client**

Whether a refresh token gets issued is the authorization server's decision, so a Model Context Protocol (MCP) client is prohibited from counting on receiving one. Any refresh token it does hold has to stay confidential both while transmitted and while stored, following OAuth 2.1 Section 4.3. These rules hold for OAuth and OpenID Connect alike in MCP authorization version 2026-07-28, which governs HTTP-based transports. For a client that desires these tokens, the recommended (SHOULD) step is adding `refresh_token` to the `grant_types` field of its client metadata.